**Which streaming and tool-runner patterns need a look for `anthropic` 1.x?**

*I heard no method was restructured in `anthropic` Python SDK 1.x, so our parsing, streaming and tool-runner code should be safe from 0.x. Correct?*

No method was restructured, but three call patterns in that area are still affected.

The first is `messages.parse(stream=...)`: find `.parse(` calls that pass `stream=`, ignoring unrelated matches like `urllib.parse` or pydantic's `.parse_obj`. The second is `compaction_control`, which marks client-side tool-runner compaction. The third is `isinstance(` checks against `Stream` or `AsyncStream`, specifically those aimed at message streams.

Record every match, decide whether it is an SDK call site, a test, documentation or an unrelated name, and rerun the searches after editing to verify the upgrade.